**Q: I'm new to this. I've got the zip file from my old computer sitting on my new one. How do I load it into Claude Desktop?**

In Claude Desktop connected to Claude for Government, where your organization allows the move:

1. Open Settings and go to **Import and export**.
2. Select **Import**, then **Choose file**.
3. Pick the zip file, select **Continue**, then **Import**.
4. Claude Desktop asks whether the file is your own export. If you created it yourself, select **Import as my own**.

At the end, the dialog reports what came over, and you select **Done**. Look for your chats in the sidebar and your projects under **Projects**. If you use Code, copy your working folders to the same place and select **Trust workspace** for each before importing.